A freelance bookkeeper inspects a raw QuickBooks profit-and-loss response for a café client and finds zero expenses and a 100% margin at the top, although the rows beneath list real costs. She worries that Claude's summary will repeat those numbers.

The business-pulse skill in Anthropic's Small Business plugin anticipates this. According to its data_sources.md file, the top-level `totalExpenses`, `grossProfit` and `grossProfitMargin` fields in the `profit_loss_quickbooks_account` response report 0 / 100% against real rows, which the file calls "a defect in the response shape". The skill therefore tells Claude never to read those three fields.

Income and expenses are to be taken from the report rows or from `monthlyBreakdown` instead. When the skill compares the café's month-to-date revenue with the prior month, those rows are where the figures come from.